An operations manager at a manufacturing company finds several quiet Claude chat projects and wants to ask whoever set them up whether they are still needed. So far he has been posting in a company channel and hoping that someone recognizes the names.

Get Chat Project Usage, the Claude API's beta endpoint at `GET /v1/organizations/analytics/apps/chat/projects`, names the creator in each row's `created_by` field. It is a user object with `id` (a tagged identifier such as `user_...`), `email_address` and `type`, which is always `"user"`:

```json
"created_by": {
  "id": "id",
  "email_address": "email_address",
  "type": "user"
}
```

The `email_address` tells him whom to contact. The whole field is null in two cases: the project was deleted before attribution was recorded, or the creator's account no longer exists. The call needs a Claude Enterprise plan and an API key with the `read:analytics` scope.